**Reviewing our MCP tunnel setup on Claude Platform: with no IP settings in the proxy config, which upstream addresses will it actually dial?**

Only private ones. By default, the proxy in an MCP tunnel (research preview) dials upstream MCP servers solely within the RFC1918 private ranges:

- `10.0.0.0/8`
- `172.16.0.0/12`
- `192.168.0.0/16`

The restriction is there as protection against SSRF (server-side request forgery). An upstream hostname that resolves outside those three ranges produces `IP validation failed: <ip> is not a private address` in the proxy log.

The default can be changed with `upstream.allowed_ips`. Be aware that setting it replaces the RFC1918 ranges instead of adding to them, and that the proxy-to-upstream connection supports IPv4 only.